**HTTPS server signed by a CA baked into the proxy's image**

You added your organization's certificate authority (CA) to the image of the Claude Enterprise MCP tunnel proxy, and a new route points at an `https://` server whose certificate that CA issued. This case takes the same change as a server with a public CA. In chart values:

```yaml
gateway:
  config:
    upstream:
      tls:
        include_system_cas: true
```

The setting's full name is `upstream.tls.include_system_cas`. Docker Compose deployments make the change in `config/mcp-proxy.yaml`.